A zoom-in/out feel across a multi-segment talking-avatar video can be had with no image edits: all segments keep one source image, and only the middle segment carries the explicit line "Medium close-up framing". The QuickDesign skill applies this technique only when the user opts in, never by default. Its UGC video pipeline lists it among the transition styles as framing-progression.